**How can I see which buckets our organization has already registered with Anthropic?** *My registration was refused as a duplicate, and the person who set this up has moved teams.*

List your External Storage records with `GET /v1/organizations/external_storage`. An External Storage is Anthropic's record of a bucket for customer-owned storage in Enterprise Frontier Safeguards (in beta). Anthropic refuses a second registration of the same bucket, and this Admin API list is how you find the existing one. A raw HTTP request, such as one from cURL, carries these headers:

```
GET /v1/organizations/external_storage
authorization: Bearer $ANTHROPIC_AUTH_TOKEN
anthropic-version: 2026-10-21
anthropic-beta: efs-2026-10-01
```

The token needs the `org:admin` scope, and its account must have the admin role. Keep the record's `id`, which starts with `estrg_`, for later steps.